**I've written PreToolUse hooks before. Can I reuse the same `permissionDecision` output, including `defer` and `updatedInput`, for PreModelSwitch?**

Partly. A PreModelSwitch hook in Claude Code (v2.1.251 or later) does return `permissionDecision` and `permissionDecisionReason` inside a `hookSpecificOutput` object, as PreToolUse does, but only three decisions are valid. `"allow"` lets the model switch proceed and also skips the confirmation Claude Code shows while the prompt cache is warm. `"deny"` cancels the switch. `"ask"` has the user confirm it, which works only for `/model` in an interactive session and counts as a refusal elsewhere.

The value `"defer"` is not accepted for this event, and neither are `updatedInput` or `additionalContext`.

```json
{
  "hookSpecificOutput": {
    "hookEventName": "PreModelSwitch",
    "permissionDecision": "allow"
  }
}
```